**`sdk_opt_in_required` in the TypeScript Agent SDK**

`sdk_opt_in_required` is a value of `fast_mode_disabled_reason`, the field on `SDKResultMessage` (Claude Code v2.1.219 or later) that names what blocked fast mode. It means the session has not opted in to fast mode. There are two ways to opt in: pass `fastMode: true` in the `settings` option, or pass it through `applyFlagSettings()`.

```typescript
import { query } from "@anthropic-ai/claude-agent-sdk";

for await (const message of query({
  prompt: "Hello",
  options: { settings: { fastMode: true } },
})) {
  console.log(message);
}
```